In a real-estate research assistant, footnotes point to the wrong listing once a conversation includes a lookup. The first user message carries two pre-loaded neighborhood reports, and a later tool call returns three listings. The developer had been restarting the count at zero for each batch.

Both batches are `search_result` blocks in the Claude Messages API, and numbering covers the entire request. The `search_result_index` field of a `search_result_location` citation is a 0-based integer giving the cited block's position among all `search_result` blocks, in order of appearance, across every message and tool result.

Here the two reports are 0 and 1, and the three listings are 2, 3 and 4. A citation with `"search_result_index": 2` refers to the first listing from the tool. The fix is one flat list of search results, built in request order and indexed with that number.